**Compaction tokens in Claude API traces: included in `gen_ai.usage.input_tokens` or not?**

Not included. The `anthropic.messages.create` OpenTelemetry span, emitted by the Anthropic SDK and the Claude API for a Messages request, reports the request's compactions in two integer attributes of their own. `anthropic.usage.compaction.input_tokens` counts the compactions' input tokens, cache reads and writes included, and sits outside `gen_ai.usage.input_tokens`. `anthropic.usage.compaction.output_tokens` counts their output tokens and sits outside `gen_ai.usage.output_tokens`. A query that reads only the two `gen_ai.usage` attributes leaves compaction usage out. When a request has no compaction, both compaction attributes are absent from the span.